Two points describe how client information is handled when an advisor runs these Claude Cowork workflows. First, no client data is held by the plugin itself; live data comes in through third-party connectors from tools the firm already uses. Second, any write back to an external system needs the advisor's approval. Both points appear in the Claude marketplace listing for the plugin Claude for Financial Advisors.